The Zoom Meeting SDK is usually not given a meeting's `join_url`, the participant link that the Zoom REST API typically returns when a meeting is created. According to the REST API skill in the Zoom plugin for Claude, a partner-built plugin in Anthropic's knowledge-work-plugins repository, developers instead use the meeting number plus the SDK signature, which is generated server-side.